Before sending a plan to three reviewers, a product manager wonders whether they can leave remarks on one specific line of code or one bullet point. She asks the engineer who wrote the page whether he has to add special markup everywhere feedback might land.

He does not. In a page made with the html-plan plugin (in the anthropics/claude-plugins-community repository), everything the reader can see is a comment target, meaning a spot the reader can attach a comment to. That covers claims, code lines, call rows, arrows, elements marked with `data-ref` in mockups, quotes, notes and list items. The author writes nothing extra to make these commentable. A reviewer can comment on a claim or a line, then press **Respond** and paste the one answer back to Claude.